Database migrations are fragile and prone to error, they need consistent handling, and their steps have a required order. Instructions to Claude for this kind of work should name one command and forbid changes to it. For example, they tell Claude to run exactly `python scripts/migrate.py --verify --backup`, with no edits to the command and no extra flags. A specific script like this, with few parameters or none, is what an Agent Skill provides at the low degree of freedom.